**Q: My plant manager mostly wants one number, the total of rows that didn't join. Isn't that enough for a report?**

It is not enough, according to the mismatch-classes reference for the data-consolidate skill in Anthropic's Claude for Manufacturing plugin, which states: "A count on its own is not a finding." A mismatch is a row that finds no partner when two datasets are joined on a key, and a bare total of them gives nobody a next step. The reference offers its own contrast. "312 mismatches" tells a plant person nothing they can act on, while "298 of them are one export covering three days the other does not" tells them to re-run tomorrow. The skill therefore reports each of its eight mismatch classes separately, with example rows alongside the counts.